**Q: Porting a Claude Enterprise Plugins API script from raw JSON to PHP, with a C# service coming later. Do the plugin field names stay snake_case?**

They change with the SDK language. For these three fields, the Java and PHP SDKs use camelCase, while the C# and Go SDKs capitalize the first letter too:

| API field | Java, PHP | C#, Go |
| --- | --- | --- |
| `served_version_pinned` | `servedVersionPinned` | `ServedVersionPinned` |
| `content_scan` | `contentScan` | `ContentScan` |
| `updated_at` | `updatedAt` | `UpdatedAt` |

Your PHP code therefore reads `servedVersionPinned` to learn whether a plugin is pinned to a version, and the C# service reads `ServedVersionPinned` for the same value, which is `false` by default.